# Pre-send checklist for an agent that compacts repeatedly

Agents that run for hours on the Claude API may summarize their history many times with on-demand compaction (beta `compact-2026-09-04`). Run these checks before each request leaves the harness.

**Any request that carries a `compaction` block**

- Exactly one block is present. A second block makes the request a 400.
- The block is first, on this request and every later one.
- If the block has a `tool_changes` field, the block is unmodified and the `inline-tools-2026-09-15` beta header is set.

**A request for another summary**

- It starts with the current block and includes `"compaction": {"type": "summarize"}`.
- It has no `context_management`, which must not share a request with `compaction`.
- It includes the `inline-tools-2026-09-15` header if the agent wants the net tool changes of the summarized messages recorded in the new block's `tool_changes`.

**The first request after the new block arrives**

- The newest block has replaced the previous one, and only the newest is sent from here on.
- The sequence is: block, kept turns (messages appended since the compaction request), new `user` turn, then a `role: "system"` message that restates whatever the summary switched off.
- That system message repeats the text instructions from summarized `role: "system"` messages. It re-declares tool changes only when the block has no `tool_changes` field, since such a block carries none; with the field present they carry over automatically and are not declared again.
- No system message sits between the block and the kept turns, where it would break their thinking.
- The re-declaring message is saved into the stored history so that later requests keep it in the same position.